The `keywords` parameter of `find_standard_statement`, a Learning Commons Knowledge Graph tool, takes a list of topic words or phrases. A standard matches if ANY of them appears in its description. The `k12-lesson-differentiation` skill begins with this search when no standard code is provided:

```
find_standard_statement(keywords=["<word or phrase>", "<word or phrase>", …], academicSubject="<subject>")
```

Claude picks the best-matching standard from the returned `standards` array. That standard's `code` can seed a follow-up code search for related standards, for example using its parent prefix to pull the whole family.